**Q: Which lines in a Claude Approvals policy trigger charges? I figured `advisory` was free since Claude only comments in our policy.**

`advisory` can be billed. If a policy names `claude/code_review` in an `if` condition or under `advisory`, you can be billed for a Code Review when a pull request opens and at each push. This rule qualifies:

```yaml
  - purpose: "A change takes two people."
    paths: ["**"]
    verdict: { claude: comments, seats: 2 }
    advisory: [claude/code_review]
```

Rules can read other classifiers as well. For `claude/diff` and for custom classifiers, each run that calls a model is billed. To limit each run of a custom classifier, set its `budget` key. Charges go to your organization's usage credits, in observe mode as well as under enforcement.